`ClientExceptionInterface`, defined by the PSR-18 HTTP client standard, gets connection-error treatment when a middleware throws it in the Anthropic PHP SDK: it surfaces as `APIConnectionException`. Middleware here means your code that runs around every HTTP request the client sends. Only one other middleware exception is handled specially, `Anthropic\Core\Exceptions\RetryableException`, which makes the SDK retry the attempt. Any exception outside these two cases arrives in the application unchanged.